The earnings-analysis skill from Anthropic's financial-services GitHub repository has one primary deliverable: a DOCX report of 8-12 pages on a covered company's quarterly results. The report contains 8-12 embedded charts, 1-3 summary tables and a complete sources section with clickable hyperlinks. An XLS model update is also listed, but as an optional deliverable for earnings updates.